**Quick one: in a Claude API tool loop, is there any reasoning after step one, or just up front?**

Thinking, the reasoning Claude does before it answers, can also happen between one tool call and the next. An agent can therefore reason about each step as it goes, so not all of its reasoning has to come before the first call.

Plan for the tokens. Thinking is billed as output tokens whether or not the response shows it. `max_tokens` is a hard limit on thinking and text together, and every request of the tool loop has its own limit. To pace the whole loop, a task budget tells Claude how many tokens the agent loop has, but it is a target and not a cap.